**Q: I'm new to Claude plugins. With Astronomer Data Agents, I think I can just describe my Airflow problem and the skills kick in by themselves. Have I understood that correctly?**

You have. The Claude marketplace listing for Astronomer Data Agents says that its skills are invoked automatically based on your prompts. The plugin has 22+ of these specialized skills for Apache Airflow and Astronomer work, and an ordinary request such as "Set up a new Astro project and deploy it locally" is one of the listing's suggested ways to use them. Automatic invocation is one of two options, since you can also trigger the skills directly.